**Inferring the failing sub-tool from an error code**

Some failures in Claude's sandbox reveal their origin and one does not. Output over the maximum size can only come from a shell command, and it is reported as `output_file_too_large`. A view or edit aimed at a nonexistent file belongs to the text editor, which answers with `file_not_found`. Bad parameters are possible in both places, so `invalid_tool_input` alone doesn't identify the sub-tool. All three are `error_code` values of the Claude API code execution tool.